A contractor named Wen has inherited a Windows meeting app from a departed colleague. The small-group code juggles several different pointers, and Wen cannot see why one object was not enough.

The breakout rooms guide in the partner-built Zoom plugin, part of Anthropic's knowledge-work-plugins repository, explains the design. In the Zoom Windows Meeting SDK, five distinct roles control breakout room functionality, and each role has its own interface. "BO" in these names stands for breakout room.

| Role | Interface |
|---|---|
| Data | `IBOData` |
| Admin | `IBOAdmin` |
| Creator | `IBOCreator` |
| Assistant | `IBOAssistant` |
| Attendee | `IBOAttendee` |

The roles are not exclusive, because a user can have multiple roles simultaneously. A host, for example, typically holds Creator, Admin and Data together. That is why the guide's example listener keeps five separate pointers, one for each interface, and Wen's inherited code makes sense when read the same way.